"What makes this brand distinctive? What is the core personality? How should content feel to the reader?" Brand guidelines generated by Tribe AI's Brand Voice plugin for Claude Cowork answer these three questions near the start, ahead of the detailed tables on voice, tone and terminology. The answer takes 2-3 paragraphs, and the plugin's guideline template (guideline-template.md) places it under the heading Executive Summary.